**Q: My token for the Zoom Meeting SDK on Android expired. I've been treating that as an initialization error. Is that the right bucket?**

No, an expired token belongs with the auth/signature mismatches. The Android Lifecycle Workflow guide in the Zoom plugin, a partner-built Claude plugin in Anthropic's knowledge-work-plugins repository, sorts failures into categories that it calls failure domains, and it keeps these two apart. Initialization errors come from SDK state, app config or package conflicts. Auth/signature mismatches come from an expired token, a role mismatch or a malformed payload. A package conflict in an Android project would thus count as an initialization error under the guide, while the expired token sits alongside a mismatched role and a malformed payload.